A hiking trail advisor worked well while Claude only streamed prose. After the developer added tools and thinking, the line that reads `text` from every incoming fragment began failing with a missing key.

Each `content_block_delta` event in the Messages API contains a `delta` with its own `type`, and the delta updates the content block at the event's `index`. The payload field depends on that type:

| `delta` type | Field to read |
|---|---|
| `text_delta` | `text` |
| `input_json_delta` | `partial_json` |
| `thinking_delta` | `thinking` |
| `signature_delta` | `signature` |

Only `text_delta` has a `text` field among these four. The handler should branch on the delta's `type`, read the matching field, and apply it to the block stored under `index`. That `index` is also the block's position in the `content` array of the final `Message`.